**Marking up a fix that waits for approval**

Suppose part numbers in a quality export would match other records once a revision suffix is removed, with the revision data moved into a separate column so it is not lost. That is the illustrative case the Claude for Manufacturing style guide uses for a fix awaiting a yes. On the page, a warning pill flags the pending state, a heading names the fix, and a paragraph explains it. The wrapper for all three is the proposal block, whose outer class is `panel proposal`:

```html
<div class="panel proposal">
  <span class="status status--warn">Awaiting approval</span>
  <h3>Strip revision suffix</h3>
  <p>37 records match if the <code>Rev 2</code> suffix is stripped from the
     quality export's part numbers. Revision data exists on that side only and
     would be preserved in a separate column.</p>
</div>
```